**Structure of AI Fluency for Scientists**

AI Fluency for Scientists, a beta Claude Academy course, is organized into six sections, in this order:

1. Lay the groundwork
2. Give AI the context and goals it needs
3. Build good habits for working with AI
4. Learn to work agentically
5. Find the edge of Claude's evolving capabilities
6. Set benchmarks for the progress that matters to you

The third one teaches seven habits that apply to any AI tool.